Suppose a developer belongs to two organizations on Claude Platform and is signing in from the terminal for the first time. A browser opens, the developer picks one of the two organizations, and then picks a workspace. The organization step applies only to people with more than one organization, while the workspace selection is part of every first sign-in. The command in the `ant` CLI (the Claude API's command-line tool) that starts this flow is:

```bash
ant auth login
```